# Upgrade Advisory: Changing Model Versions on Azure-Hosted Microsoft Foundry

**Applies to:** applications on Microsoft Foundry (hosted on Azure) that use threshold compaction through the Messages API. The feature is in beta. It summarizes older context automatically when input tokens reach a trigger, 150,000 by default.

**Why a version change needs a check.** Foundry's two hosting variants do not match. Only 7 models are listed for the feature when Foundry is hosted on Azure, against 17 when it is hosted on Anthropic. A higher version number does not imply support.

**Opus, 5.5 to 5.6.** This step leaves the Azure-hosted list, which names Claude Opus 5.5, Claude Opus 5 and Claude Opus 4.8. Claude Opus 5.6 is missing, as are Claude Opus 4.7 and Claude Opus 4.6. Anthropic-hosted Foundry lists all six versions.

**Sonnet, 5 or 5.5 to 5.6.** This step stays inside the list. Claude Sonnet 5.6, Claude Sonnet 5.5 and Claude Sonnet 5 are supported on both Foundry variants and on Claude Models on Google Cloud (Google managed). Going back to Claude Sonnet 4.6 is different: Anthropic-hosted Foundry and the Google-managed offering list it, and Azure-hosted Foundry does not.

**Switching to Fable or Mythos.** Versions 5.2, 5.1 and 5 of Claude Fable and Claude Mythos are listed on Microsoft Foundry (hosted on Anthropic) only, of the two variants.

**What stays the same.** Whichever listed model you choose, each Messages API request that uses the feature needs the beta header `compact-2026-01-12`. Beta headers give access to experimental features and new model capabilities ahead of their arrival in the standard API.